**Checklist: before, during and after a privileged `ant` login**

Use this list when the `ant` CLI needs `org:admin`, the OAuth scope for the Claude API's organization-administration endpoints. An ordinary login leaves privileged scopes out, so you must ask for this one. The `--admin` flag needs `ant` 1.39.0 or later.

**Before**

- Run `ant profile list` and note which profile (stored login) has the `*` that marks it as active.
- Check whether `ANTHROPIC_BASE_URL` points at a proxy or gateway. If it does, begin every command on the admin profile with `env -u ANTHROPIC_BASE_URL`.

**During**

```sh
ant auth login --profile admin --admin --base-url https://api.anthropic.com
```

- `--admin` layers `org:admin` over the scopes the login already requests, so other commands continue to work. The exception is a profile that already stores `org:admin` alone.
- `--base-url` steers the login away from a proxy or gateway.
- The scope is granted only when your role has it.

**After**

- Run `ant profile set base_url https://api.anthropic.com --profile admin`. A profile that existed earlier retains the base URL of its first login.
- Look at `ant auth status` while `admin` is active to confirm what the token carries.
- Undo the switch. Naming a profile at login activates it, so run `ant profile activate <profile>` with the one you noted. Choose a different listed profile if nothing was marked or if the privileged profile was the marked one.
- If no other profile exists, and only then, run `env -u ANTHROPIC_BASE_URL ant auth logout --all`. It deletes all profiles and credentials.